The tabular-review skill in the corporate-legal plugin (Anthropic's claude-for-legal repository) offers two paths to a schema, meaning the typed list of columns that the review table will contain. On the first path, the user picks a template from the `references/` folder, where the M&A diligence standard is the default. On the second, the user describes the columns in natural language and Claude structures them into the typed schema.